**Production readiness checklist for a Ruby service that calls Claude**

Use these checks before releasing an application built on the Anthropic Ruby SDK, the `anthropic` gem.

**Know the API version.** The SDK's major version fixes the Claude API version: requests use the one that was current when that major version came out. API version `2026-10-21` first appears in SDK 2.0.0. Treat a major gem upgrade as the step that moves the service to a newer API version, and plan it accordingly.

**Expect type refinements in ordinary updates.** The gem observes SemVer conventions, with one stated interpretation. Better `*.rbi` and `*.rbs` definitions don't count as breaking changes, and these files are non-runtime. If the build runs a type checker against them, run it again after updating the gem.

**Review where the process forks.** Threads may share an `Anthropic::Client` freely because instances are threadsafe. Fork safety is conditional and holds only while no HTTP requests are in flight. Confirm that forks happen when the client has nothing outstanding.

**Audit other shared SDK objects.** Apart from the client, and unless otherwise specified, SDK classes carry no locks for their internal data. List any such objects that more than one thread touches.

**Turn on tracing if you want per-request visibility.** The SDK works with OpenTelemetry. Registering a tracer provider in the application is the trigger, and from then on each request the SDK sends yields a span. Verify that the provider is registered and that the spans are being sent to your observability platform.